An accountant who codes on weekends has Node.js 22+ installed and an Anthropic API key with Managed Agents access, and he wants the sample console running on his laptop. Anthropic's Research Desk workshop app, a web console for a team of Claude Managed Agents that read SEC filings, starts with five commands:

```bash
git clone https://github.com/anthropics/cwc-workshops.git
cd cwc-workshops/research-desk
npm install
cp .env.example .env.local     # fill in ANTHROPIC_API_KEY and EDGAR_IDENTITY
npm run dev                    # http://localhost:3100
```

After copying the example file, he fills in two values in `.env.local`: `ANTHROPIC_API_KEY` and `EDGAR_IDENTITY`. The second exists because EDGAR requires a contact identity on automated requests; any real email address works. Running `npm run dev` then serves the app at http://localhost:3100, where the Setup tab shows whether the credential and the EDGAR identity are present.